# How to Export Your Claude Data on a Free, Pro, Max, or Ultra Plan

Individual Claude users on the Free, Pro, Max, and Ultra plans can request a data export, a downloadable copy of what their account holds. It contains conversation data, the user data for the account, and any voice recordings shared with Anthropic. The original files you uploaded are not part of it, and your saved Personal Finance dashboard is not included yet.

**Before you start:** use the Claude web app or Claude Desktop. Claude for iOS and Claude for Android cannot run an export.

1. Open Settings > Privacy.
2. Click "Export data".
3. Wait while the export is generated. A small delay is possible.
4. Check the inbox of the email address associated with your Claude account. The download link arrives there once processing finishes.
5. Make sure you are signed in to that Claude account, because the link won't download your data otherwise.
6. Open the link and download the file right away.

Step 6 is time-sensitive for two reasons. The link expires 24 hours after it is created, and it may work only once. Request the export when you will be able to check your email and complete the download.

Missing the window is recoverable while your account is open. Return to Settings > Privacy on the web app or Claude Desktop, click "Export data" again, and use the new link that is emailed to you. The exception is a link sent because a personal account closed: that export cannot be repeated.